# Case study: adding streamed structured outputs to an app on claude-sonnet-4-6

A Java application already streams replies from claude-sonnet-4-6. Its maintainers want those replies as Java objects, using structured outputs, the Claude feature in which a JSON schema describes the response. Three questions came up during planning.

The first was whether a model change was required. It was not, because claude-sonnet-4-6 supports structured outputs. Five other 4-series models do as well: claude-haiku-4-5-20251001, claude-opus-4-5-20251101, claude-opus-4-6, claude-opus-4-7 and claude-opus-4-8.

The second was whether streaming had to go. Structured outputs work with streaming, with one requirement on order: the full response has to be accumulated before the JSON is deserialized. In the Claude Java SDK the plan became three steps:

1. Collect the JSON strings from the stream events with `MessageAccumulator`.
2. Once the response is fully accumulated, call `MessageAccumulator.message(Class<T>)` with the schema class.
3. Work with the resulting `StructuredMessage`, which is converted from the accumulated `Message` and deserializes the JSON into the class automatically.

The third was what the new schema meant for data retention. Structured outputs have a qualified status for zero data retention (ZDR). Prompts are not stored, and neither are Claude's outputs. The JSON schema alone is cached, for up to 24 hours counted from its last use. Restrictions apply to Covered Models. One maintainer asked whether strict tool use, enabled with `strict: true` on a tool, would need a separate review of terms if they adopted it later. The same terms cover it, since it uses the grammar pipeline that structured outputs use.